A hiking-guidebook publisher guesses whether Claude Opus 5.6 has finished a long trail guide by checking whether the text ends with a period. The guess is often wrong.

Resumable Messages on the Claude API (beta, header `resumption-2026-10-08`) give an explicit signal. The feature lets one assistant turn span several requests, and a paused response carries a resumption token in `stop_details.resumption`. Resume only when that field exists and its type is `available`. Otherwise resuming is over, and the next step depends on `stop_reason`. Stops such as `end_turn` and `tool_use` have no `resumption` field at all, so test for it before reading it. In the Python SDK:

```python
resumption = None
if details := response.stop_details:
    match details.type:
        case "max_tokens" | "server_timeout" | "pause_turn":
            resumption = details.resumption

if resumption and resumption.type == "available":
    token = resumption.token  # send this back in the next request
```